Your codebase may already define a homemade sleep tool for Claude under the name `wait`. When you adopt async tools on the Messages API (Claude Opus 4.8 and newer), which let slow custom tool results be sent later, that homemade tool won't satisfy the requirement to declare a way to pause. Keeping it alongside the official entry isn't possible either, because `tools` can't hold both. Give yours another name, for example `sleep_briefly`, which leaves `wait` free for the wait tool of type `wait_20261101`.